**Initials in the file names**

To recognize its own uploads, a furniture maker's build script adds a marker file to every copy of a cut-list plugin. The developer wants to drop this trick.

Plugins and versions in Claude Platform's Plugins API already record their creator in `created_by`. One belongs to you when that field is an `api_actor` whose `api_key_id` is the ID of your key. To learn the ID, read an earlier upload made with the same key and note the `api_key_id` shown there. The script can then compare against it after a `5xx` or a lost response.

This test has limits. If several runs use that one key, or the ID is unknown, also compare the version's `release_notes` with what was uploaded. When it remains unclear, treat the plugin or version as not yours.